**Questions administrators ask about Claude Code's MCP lists and Anthropic's own servers**

`allowedMcpServers` names the MCP servers that Claude Code may load, and `deniedMcpServers` names those it must refuse. These answers cover how some servers used by Claude's own features relate to the two lists.

*Must I allowlist Slack servers so that Claude Tag keeps working?*
No. The servers that a Claude Tag session uses to read the Slack thread and post its replies load without any allowlist entry.

*We run a self-hosted runner. What happens to `claude-code-remote` if I leave it off the list?*
It still loads, because on a self-hosted runner this server skips the allowlist check. When no entry matches it, though, only its repository tools are available.

*Does publishing artifacts need an entry?*
From Claude Code v2.1.337 onward, `claude-artifacts`, the server Claude publishes artifacts with, can load even when the allowlist doesn't mention it.

*Can I end artifact publishing by denying that server?*
Don't count on it. Claude might fall back on the built-in `Artifact` tool and publish anyway. The control that stops publishing is turning artifacts off for your organization.

*If a server appears on both lists, which one wins?*
The denylist. A match against a `deniedMcpServers` entry keeps the server blocked regardless of its place on the allowlist.

*Which settings can hold a deny entry that blocks a server?*
Claude Code acts on `deniedMcpServers` entries found in managed settings, in user settings, or in what is supplied through the `--settings` flag.